Hana keeps a tally of morning alerts about the order-support agents of a garden-seed catalog, and this month's tally has gaps. She suspects a flaky mail relay.

Before blaming the relay, she should rule out the cases where risk detection on a self-hosted Managed Agents server has no email to send that day:

- **The check failed or reached the spend limit.** Such a check sends no email.
- **A restart failed the daily check.** The email waits for the next daily check.
- **She dismissed the session.** Risk detection emails about a dismissed session only if a later review flags it again.

Emails about flagged sessions also need a daily check that finds new high-risk ones. If Hana finds a day when an email really was due, she can send a test email and search the server log for `risk detection email`.